The logs of a real-estate listing writer say only "call failed: 400." Each incident sends the developer back to reproduce the request by hand to learn what went wrong.

Claude API error responses carry a JSON body with more detail than the status code:

```json
{
  "type": "error",
  "error": {
    "type": "invalid_request_error",
    "message": "max_tokens: Field required"
  },
  "request_id": "req_011CSHoEeqs5C35K2UUqR7Fy"
}
```

The top-level `type` is `"error"`. The nested `error` object holds its own `type`, which names the error category, and a `message`, which describes the problem. Here the message shows that the required `max_tokens` parameter was left out. The `request_id` field sits at the top level, beside `error`.

Two fields are named `type`, so the category must be read from `error.type`. Logging `error.type`, `error.message` and `request_id` on each failure gives the developer what the bare status code lacked.